**Organization settings: Data and privacy**

Data and privacy is the page under **Organization settings** in claude.ai where an organization sets its retention policy. That policy applies to the claude.ai chat, file, and project content accessible through the Compliance API, unless a user deletes the content sooner. The setting has a second effect. If it specifies a finite custom conversation retention period, local session transcripts (from sessions on users' machines) are stored for that period in place of the 6-year default.